**Braces and quotes where readable lines were expected**

Kofi is a student finishing his first Model Context Protocol (MCP) server. His tool returns a Pydantic object holding weather alerts. When he inspects the result, the text part is a block of JSON, and he had hoped for lines like `Event:` and `Area:`.

This is how the Python MCP SDK (2.4.0 or higher, Python 3.11 or higher) behaves: a tool that returns the Pydantic model alone sends that model's JSON as its text. To control the wording, the tool returns a `CallToolResult`, which carries hand-formatted text alongside the structured content. The text goes in `content` for the language model to read, and the JSON stays available in `structured_content` for applications. Below, `alerts` is his Pydantic object and `text` is the string he formatted.

```python
from mcp.types import CallToolResult, TextContent

# Model alone: its JSON becomes the text
return alerts

# CallToolResult: hand-formatted text plus structured content
return CallToolResult(
    content=[TextContent(type="text", text=text)],
    structured_content=alerts.model_dump(mode="json"),
)
```